A ski resort closes its lifts for a week of maintenance, and the developer wants the agent that posts slope reports each dawn to stop firing. One report is half written right now and should finish, and she still wants to try a new report by hand midweek.

Pausing fits all three needs. The agent runs as a scheduled deployment in Claude Managed Agents (beta, header `managed-agents-2026-04-01`), a resource that starts sessions on a cron schedule. In Python:

```python
client.beta.deployments.pause(deployment.id)
```

From that moment, scheduled triggers are suppressed. A session that an earlier run already started carries on, so the half-written report isn't cut off. The `run` endpoint still accepts manual runs during the pause, which covers the midweek trial. The deployment's `paused_reason` reads `{"type": "manual"}` while it is paused this way, and unpausing clears that field.